**When `builtinToolPolicy` decides on every shell command**

Every shell command in a Manual mode session is left to `builtinToolPolicy` when Claude's main conversation makes no request for the inference provider's review. No session details are sent for that review either. In the Claude tab of Claude Desktop 19.39161.1 or later on Amazon Bedrock Mantle, this is the case on earlier models: Claude Sonnet 4 and 4.5, Claude Opus 4 and 4.1, and the Claude 3 models, 3.5 and 3.7 among them.